A permission prompt can show up in Claude Code's auto mode for a call you already covered with an allow rule. One cause is that Claude is reading from a network path, which prompts regardless of the rule. Another is a connector tool your organization configured as `ask`, provided that setting reaches Claude Code in the session. The third is an MCP tool flagged so that it asks you directly despite the rule, and that flag is named `requiresUserInteraction`.